CMO Studio, a plugin in the Claude marketplace for putting apps online from AI agents such as Claude Code and Cursor, includes hosting among its services. Its listing names four kinds of project that this hosting supports: Node.js, Python, .NET and static. Hosting sits alongside Postgres databases, file storage and transactional email in what the listing describes.